**`bio` in a Claude Fable 5.2 refusal**

`bio` is the refusal category that Claude Fable 5.2 reports in `stop_details.category` when a request could enable biological harm, for instance by supplying dangerous lab methods. It arrives together with `stop_reason: "refusal"`. Life sciences work that is benign can trigger the classifier as well. For life sciences work on the Claude API, the relevant route is Anthropic's Life Sciences Verification Program.